**Troubleshooting page reads in a browser use executor**

These entries apply to applications that handle calls from Claude's browser use tool, `browser_toolset_20260801`, through the Messages API. The executor is the application code that runs each call in its browser.

**An element is missing from `read_page` output.** Check `filter` first. With no filter, the accessibility tree covers every visible element, and `"interactive"` reduces it to visible interactive elements. Only `"all"` adds elements outside the viewport. Check `depth` next: it caps how deep the tree goes, with a default of 15 and a minimum of 1.

**The tree is enormous.** The executor should stop at 50,000 characters and say in the returned text that it did so. The API does not enforce this convention. The notice gives Claude the cue to request a smaller `depth`, or to pass a `ref` that limits the read to one element's subtree:

```json
{ "filter": "interactive", "depth": 5, "ref": "ref_2" }
```

**A tagged element sits off screen.** Once an element has a reference such as `[ref_2]`, `scroll_to` brings it into view through a `RefTarget`. The `scroll` member works differently: it needs a viewport coordinate (`CoordinateTarget`) and a `scroll_direction` of `"up"`, `"down"`, `"left"` or `"right"`, and it moves 3 wheel notches unless `scroll_amount` gives another number from 1 to 10.

**The page is broken and Claude has no diagnostics.** `read_console` and `read_network` are disabled by default and must be enabled in the toolset's `configs`. The first reports log, warning and error lines. The second reports each request's method, URL, status, MIME type and timing.

**A second diagnostic read shows fewer lines.** That can be correct. Both members return one line per entry and cover only what accumulated since the last read.